Marisol, a care coordinator at a clinic network, wants Claude to help her inside her web browser. Her employer uses a HIPAA-ready Claude Enterprise plan, and its Primary Owner has applied the HIPAA configuration to Claude Code (local mode) and Claude Cowork (local mode). She finds the browser feature switched off.

The feature she is after is Claude in Chrome. With the HIPAA configuration in place, Claude in Chrome stays off until an Owner enables it in Organization settings > Claude in Chrome, so Marisol has to ask an Owner instead of changing it herself. The Owner should also know that switching it on does not change its status under Anthropic's Business Associate Agreement (BAA). Claude in Chrome is not covered under the BAA, whether or not an Owner has turned it on.